**Q: I registered a header for my collector when creating a telemetry destination on the Claude API, and I figured I could read its value back from the response. All I see is the name. Is that a bug?**

That's the intended behavior. Header values on a telemetry destination are write-only, and the API never returns them. The response object lists the registered request headers by name only, in `header_names`, which is an array of strings.

You supply the headers through the optional `headers` map in the body of `POST /v1/organizations/telemetry_destinations`, and they are sent with every delivery to your OTLP/HTTP endpoint. Use `header_names` to confirm which headers are registered, and keep your own copy of any value you'll need again. The `last_error` message under `delivery_health.traces` never contains a header value either.